**Q: pptxgenjs: clickable link inside a table cell. How does S&P Global's funding-digest skill do it?**

In pptxgenjs, a hyperlink is added to a table cell through the `options.hyperlink` property on the cell object. The funding-digest skill in the S&P Global plugin (anthropics/financial-services repository) uses it for the Capital IQ deal links in its Top Deals table:

```javascript
// Table cell with Capital IQ deal link
{
  text: "View →",
  options: {
    hyperlink: {
      url: `https://www.capitaliq.spglobal.com/web/client?#offering/capitalOfferingProfile?id=${transactionId}`
    },
    color: "2B5797",
    fontSize: 9,
    fontFace: "Arial"
  }
}
```

The `text` value is what the reader sees, and `url` is the destination. The remaining options set the link in muted blue (`2B5797`), size 9, Arial.